**Showing an artifact to someone who won't sign in**

For a viewer who isn't going to sign in to claude.ai, a page published by Claude Code can still be made reachable by link. Such a link isn't limited to your intended reader: any person on the internet can open it. This is what sharing an artifact publicly means, an artifact being the live web page your session produced. If you're on a Team or Enterprise plan, an Owner controls this kind of sharing.